A chief of staff asks the finance team what Claude's work in meetings costs the company, expecting a single line. The legacy Claude Enterprise cost report, `GET /v1/organizations/analytics/cost_report`, offers the product value `claude_meetings` with `group_by[]=product`, but that row covers only part of the answer.

`claude_meetings` is work that Claude Meetings runs for the organization rather than for a user account. Some of that work is reported under `claude_code` instead, including work from before the organization's reports began to show `claude_meetings`. Other Claude Meetings usage, such as Claude using a member's connectors in a meeting, counts as the member's own usage and does not appear under `claude_meetings`. Finance should present the row with those limits stated.

Calling the report takes a Claude Enterprise plan and an API key with the `read:analytics` scope, and new integrations use `GET /v1/organizations/analytics/cost`.